Every Friday, an operations coordinator at a retailer opens each Claude Platform workspace and compares it with last week's notes to catch edits. With dozens of workspaces, the chore takes most of an afternoon.

The Claude Compliance API can point her to the ones that changed. Its activity feed includes the type `platform_workspace_updated`, returned as a `PlatformWorkspaceUpdated` object, which records that a workspace was updated. She asks for only those:

```
GET /v1/compliance/activities?activity_types[]=platform_workspace_updated
```

Each result has `workspace_id`, the tagged ID of the updated workspace, and an `actor`. An optional `updates` array can list the fields that changed, such as `name` or `display_color`, with `previous_value` and `current_value`. One caution for her script: `activity_types[]` cannot be combined with `exclude_activity_types[]` in the same request.